**The startup window when Claude Desktop can allow any SSH host**

Every time Claude Desktop starts, some time passes before the organization's server-managed settings arrive. During that window, a machine with no locally deployed host list may accept an SSH connection to any host. From v4.16336.0 onward, Desktop narrows the gap by consulting a stored copy of the previously fetched server list, provided the copy is less than 30 days old. Users are able to modify or remove that copy, so administrators shouldn't treat it as a control. The dependable fix is an `sshHostAllowlist` in the managed settings on the computer itself.